The name school-mentor appears twice in the Claude marketplace listing of the AI School by MakeBox plugin, and the first entry is the onboarding component. It onboards a learner to the school and guides them along their personal learning path. The listing says to use it when someone wants to learn to work with AI, Codex, Claude, agents, MCP, SaaS or automations.